Fourteen emails and nine faxes can go out before some busy medical practices reply to outbound outreach from the health insurer Curative. Inbound deals start differently, with a practice completing the form on Curative's website. The practice is then researched and sent proposed rates drawn from a purchased claims data set and from the price-transparency files payers must now publish, and providers get to see that market rate data as an aid to negotiation. Both kinds of lead are handled by Gwen, Curative's provider-contracting agent.